Getting a first reply from Claude in a Rust program takes four steps with Anthropic's public beta `anthropic` crate: build a client from the `ANTHROPIC_API_KEY` environment variable, describe the request, await the result, and print its text. Those steps correspond to `Client::from_env()`, `MessageCreateParams::new`, `client.messages().create(params).await?` and `message.text()`. The request types `MessageCreateParams`, `MessageParam` and `Model` live in `anthropic::types::messages`, and `main` returns `anthropic::Result<()>` so that `?` can pass errors up.

```rust
use anthropic::Client;
use anthropic::types::messages::{MessageCreateParams, MessageParam, Model};

#[tokio::main]
async fn main() -> anthropic::Result<()> {
    let client = Client::from_env()?;
    let params = MessageCreateParams::new(
        Model::ClaudeOpus5_6,
        [MessageParam::user("Hello, Claude")],
        1024,
    );
    let message = client.messages().create(params).await?;
    println!("{}", message.text());
    Ok(())
}
```